**Zoom Video SDK for Web: prerequisites**

The Zoom Video SDK for Web has three prerequisites, as listed by the Zoom plugin for Claude. The first is a set of Video SDK credentials from the Zoom Marketplace at marketplace.zoom.us, where signing in is required. The second is an SDK Key and Secret. The third is a modern browser, and the plugin names four of them: Chrome, Firefox, Safari and Edge.